**`agent.thread_message_sent` as the cause of an empty preview**

`agent.thread_message_sent` carries a subagent's reply to its coordinator in Claude Managed Agents (beta), and that reply is never previewed. Live previews, enabled with `event_deltas[]` on a thread stream, cover plain assistant text only. A worker whose sole output is its report therefore streams no deltas, even when the opt-in is correct and the thread is the right one. The remedy is in the subagent's prompt, which must have it write the answer as a plain assistant message in its own thread first and report to the coordinator only afterward.